An admin who needs the parent organization ID ahead of enrolling in Claude centralized management has two places to copy it: Settings > Organization in Console, or Organization settings > Organization and access in Claude. After the company has enrolled in this Enterprise-plan beta, the ID is also in the parent console. Renaming the parent, which updates the organization switcher and everywhere else the name shows, is open to parent owners and admins on the same page, called General.